The egress proxy in the Kubernetes tier of the Claude Agent SDK hosting cookbook stands between the agent pods and Anthropic's API. It terminates the TLS connection coming from the agent pod, then re-encrypts the request and sends it on to `api.anthropic.com`. Agent pods connect to it on port 443, and its TLS certificate is generated with `openssl`, which is one of the tier's listed prerequisites.